A parking-garage operator feeds its agent's activity into a nightly summary job. The job converts each policy name and reason into a fixed enum, so a single unfamiliar value would abort the whole night's report.

Clients of Claude Managed Agents should be written to tolerate values they haven't seen in two places on tool-use events: `evaluation.type`, which names the permission policy (such as `always_allow`, `always_ask` or `auto`), and `reason_code`, which explains `ask` and `deny` outcomes under `auto` (such as `high_risk` or `indeterminate`). A fallback branch does the job, here in Python:

```python
KNOWN = {"always_allow", "always_ask", "auto"}

policy = event.get("evaluation", {}).get("type")
label = policy if policy in KNOWN else "other"
```

The same fallback suits `reason_code`. The job can keep the raw value for later inspection and still count outcomes from the top-level `evaluated_permission`. The `.get` calls also cover events with no `evaluation` object.